**`mcp-publisher.exe` on Windows**

`mcp-publisher.exe` is the Windows build of the official CLI for publishing Model Context Protocol (MCP) servers to the MCP Registry, which is in preview. It ships in `mcp-publisher_windows_$arch.tar.gz`, where `$arch` is `arm64` or `amd64`. This PowerShell command downloads and extracts it:

```powershell
$arch = if ([System.Runtime.InteropServices.RuntimeInformation]::ProcessArchitecture -eq "Arm64") { "arm64" } else { "amd64" }; Invoke-WebRequest -Uri "https://github.com/modelcontextprotocol/registry/releases/latest/download/mcp-publisher_windows_$arch.tar.gz" -OutFile "mcp-publisher.tar.gz"; tar xf mcp-publisher.tar.gz mcp-publisher.exe; rm mcp-publisher.tar.gz
```

The command leaves one step to you: move `mcp-publisher.exe` to a directory in your PATH.